**Going through the vault to reach a credential**

Looking directly under `client.beta` for a credentials resource in Claude Managed Agents (beta) leads nowhere, because the SDK places credentials one step down, inside vaults. Whatever can be done to a vault (create, retrieve, update, list, delete, archive) can also be done to a credential, and credentials have a seventh method named `mcp_oauth_validate`. The full path is `client.beta.vaults.credentials` in Python and TypeScript, or `Vaults.Credentials` in Go.

```python
# Python
client.beta.vaults.create
client.beta.vaults.credentials.create
client.beta.vaults.credentials.mcp_oauth_validate  # credentials only
```